**Keeping Claude in Slack to the people who hold seats**

An architecture practice on a Claude Team plan has twelve staff with Claude accounts and a Slack workspace that also includes interns and visiting engineers. Elena, the practice manager and an Owner of the Claude organization, wants only the twelve to give Claude work.

Claude Tag, which puts Claude in Slack, has a Team plan setting for this: **Restrict to your organization**. It limits Claude to people with a Claude account in the organization. Elena finds it under **Claude's access**, on the **Channels** tab, by opening the **Slack** row and then the **Advanced** tab. It governs DMs as well as channels.

One exception matters to her. The limit applies only outside Slack Connect channels, so she shouldn't count on it in a Slack Connect channel where Claude is present.